**Q: We sell through Shopify, and we also have data in Meta, Google and Klaviyo. I'm assuming Polar Analytics can pull all four together for Claude. Have I got that right?**

Yes. Shopify, Meta, Google and Klaviyo are the four sources that the Polar Analytics listing in the Claude marketplace names outright, and it adds "45+ other data sources" beyond them. Polar Analytics connects these sources into what Polar calls a unified semantic layer, the single layer in which the connected data comes together. According to the listing, that layer has three features: validated metrics, custom business rules and cross-platform attribution.